Getting dynamic routing for Claude on Amazon Bedrock's `bedrock-runtime` endpoint is a matter of the model ID. The TypeScript code below targets Claude Opus 4.6; because that model is numbered 4.6 or lower, install the SDK with `npm install @anthropic-ai/bedrock-sdk@0`.

```typescript
import AnthropicBedrock from "@anthropic-ai/bedrock-sdk";

const client = new AnthropicBedrock({
  awsRegion: "us-west-2"
});

const message = await client.messages.create({
  model: "global.anthropic.claude-opus-4-6-v1",
  max_tokens: 256,
  messages: [{ role: "user", content: "Hello, world" }]
});
```

Python's equivalent client is `AnthropicBedrock(aws_region="us-west-2")`, imported from `anthropic`. In both languages, what selects the global endpoint is the `global.` prefix in front of the base model ID.